**Q: For SMART Backend Services, do I just send my signed JWT to the FHIR server as the bearer token?**

No, the signed JWT is exchanged for an access token first. In SMART Backend Services, the SMART on FHIR flow for automated systems with no user, the client POSTs the JWT to the token endpoint as `client_assertion`, together with `grant_type=client_credentials` and a system scope such as `system/*.rs`. The `smart-auth.md` example in the `fhir-developer` skill of Anthropic's experimental Claude for Healthcare plugin does this, with `assertion` holding the signed JWT:

```python
response = requests.post(TOKEN_ENDPOINT, data={
    "grant_type": "client_credentials",
    "scope": "system/*.rs",
    "client_assertion_type": "urn:ietf:params:oauth:client-assertion-type:jwt-bearer",
    "client_assertion": assertion
})
token = response.json()["access_token"]

headers = {"Authorization": f"Bearer {token}"}
patients = requests.get(f"{FHIR_BASE}/Patient", headers=headers)
```

The returned access token goes into FHIR requests as `Authorization: Bearer <token>`.